**Writes go to Admin Activity, reads to Data Access?**

*I've been sorting audit logs by the rule "mutations are Admin Activity, reads are Data Access." Does that hold on Claude Models on Google Cloud (Anthropic managed)?*

It doesn't. The encryption key routes under `/v1/organizations/external_keys` land in Admin Activity audit logs, and that includes their `GET` routes. The Safety Case route `POST /v1/compliance/review/cases/{id}/respond` goes to Admin Activity as well.

Plenty of writes go the other way. Memory store, deployment and Dreams routes use the Data Access type whether they read or write, so deleting a memory store or running a deployment is a Data Access event. Usage report routes and the Safety Cases read routes are Data Access too. Those logs are off by default and must be turned on.